Developers bringing Zoom's Meeting SDK into an Android app deal with several topics: authenticating, starting or joining a meeting, working with the default UI or a custom UI, and using in-meeting feature modules. Those topics make up the stated scope of one file in the Zoom plugin for Claude, a partner-built plugin kept in the anthropics/knowledge-work-plugins repository on GitHub. That file is `skills/meeting-sdk/android/android.md`, and its title is Meeting SDK Android Guide.